# An AI chief of staff built on the Claude Agent SDK

"The chief of staff agent" is a Claude Cookbook notebook, published September 12, 2025, that teaches multi-agent system design with the Claude Agent SDK in Python. It covers subagents, hooks, output styles and plan mode through one running scenario: a 50-person startup that just raised a $10M Series A, whose CEO needs data-driven insights. The finished agent coordinates specialized subagents for different domains, aggregates insights from multiple sources, and delivers executive summaries with actionable recommendations.

The notebook's text calls the library the Claude Code SDK. It states that the SDK brings feature parity with Claude Code, so a developer can use all of Claude Code's capabilities programmatically and in a headless manner.

Setup needs two classes from the `claude_agent_sdk` package. `ClaudeAgentOptions` holds the configuration, and `ClaudeSDKClient` is the client that runs the agent. The notebook fixes one model for all of its examples, Opus 5.5, chosen for its superior planning and reasoning capabilities.

```python
from claude_agent_sdk import ClaudeAgentOptions, ClaudeSDKClient

MODEL = "claude-opus-5-5"

messages = []
async with ClaudeSDKClient(
    options=ClaudeAgentOptions(
        model=MODEL,
        cwd="chief_of_staff_agent",
        setting_sources=["project"],
    )
) as agent:
    await agent.query("What's our current runway?")
    async for msg in agent.receive_response():
        messages.append(msg)
```

Three steps make up the pattern. The `async with` block opens the client with its options and binds it to `agent`. The call to `await agent.query(...)` sends the prompt. The `async for` loop over `agent.receive_response()` then yields each message, which the code can process as it arrives and collect in a list for display afterward.